**Can someone lay out who sees what? I have to explain EFS bucket contents to my manager, and I keep mixing up our access with Anthropic's.**

Enterprise Frontier Safeguards (EFS, in beta) has three data categories, each with different readers:

| Category | Contents | Who can read it |
| --- | --- | --- |
| Sealed Safety Data | Prompts, responses, and model reasoning, encrypted in Anthropic's format | Not your team; it's for automated safety monitoring |
| Transcripts | Readable copies of prompts and responses | Your team; Anthropic's identities can't read them in your bucket |
| Safety Correspondence | Safety Cases, Safety Notices, and your Safety Case Responses | Your team and Anthropic |

Safety Correspondence is the shared category, and it never contains prompts or responses. Sealed Safety Data stays unreadable to your team even in storage that you own.